The one-page snapshot produced by business-pulse, a skill in Anthropic's small-business plugin, reports on five areas, each tied to particular tools. Cash position comes from the ledger, which may be MYOB, NetSuite, QuickBooks, Xero, or Zoho Books. Sales trend comes from PayPal, Square, or Stripe. Pipeline movement comes from HubSpot, this week's commitments come from Calendar, and urgent watch-list items come from Gmail or Microsoft 365 and from Slack.